**Reference entry: the Cloud SQL SQL Server plugin**

Cloud SQL SQL Server is a plugin listed in the Claude marketplace on claude.com. Its purpose is given in a single line of description: "Connect to Cloud SQL for SQL Server". The listing marks the plugin as Anthropic verified.

| Field | Value |
|---|---|
| Plugin name | Cloud SQL SQL Server |
| Type of listing | Plugin in the Claude marketplace |
| Description | Connect to Cloud SQL for SQL Server |
| Label | Anthropic verified |
| Installs shown when the listing was recorded | 406 |
| Address | https://claude.com/marketplace/plugins/cloud-sql-sqlserver |

Three similar strings are attached to this plugin, and each has a different job. The plugin's title is Cloud SQL SQL Server, with "SQL" written twice in a row and no "for". The system that the plugin connects to is Cloud SQL for SQL Server, which does include "for". The last part of the listing's web address is `cloud-sql-sqlserver`, in lowercase, with two hyphens and with "sqlserver" written as one word.